Certified queries and live sharing are available in Claude Data on Team and Enterprise plans. They work on web, desktop, and mobile. Both need a data connector, such as a warehouse or CRM. Certified queries are official queries that a data team has approved for new dashboards to reuse, and live sharing lets people in the organization see a shared dashboard's results from the sharer's connections.